Can a company working toward SOX 404 compliance rely on organization-wide controls, such as a code of conduct or a risk assessment process, in place of controls at the process level? Typically it cannot, says the finance plugin in Anthropic's `knowledge-work-plugins` repository. Its `audit-support` skill calls these broad controls entity-level controls and holds that they can play a mitigating role but are typically not a substitute for process-level controls.